**From medium to high: a default effort change**

High replaced medium as the default effort level when Claude Code 2.1.94 was released, for API-key, Bedrock/Vertex/Foundry, Team, and Enterprise users. The changelog names only those groups for this change. Anyone among them who wanted a different level than the new default could control it with the `/effort` command.